Which entry in the `tools` array can hold a prompt-cache breakpoint? In the Claude API any tool can, whether user-defined or Anthropic-provided, with MCP toolsets and the wait tool included. The exception is a tool that sets `defer_loading: true` to be loaded later by tool search, so choose a non-deferred one. For the computer use and browser use toolsets the marker sits on the entry itself, as in this example of the property, `cache_control`:

```json
{
  "type": "computer_toolset_20260801",
  "cache_control": { "type": "ephemeral" }
}
```